Watching Genie's progress and seeing its visualizations and results inline depends on the client in use. Where the client supports MCP Apps, it renders an interactive display of all three, which the Claude marketplace listing calls a View. This capability comes with the Databricks Genie connector, through which Claude sends natural-language questions about enterprise data to Databricks Genie.